`prompts/06-post-parity.md` is the last prompt routed by the `code-migration` skill in the Claude Code Migration Kit. It runs after the Step 6 done-gate passes with both counts documented, as described under Step 6 of the kit's README. Claude collects the port markers, classifies them as fix-now or document-and-close, and ships each fix as its own flagged change proved by a parity re-run. The phase ends at its own gate.